**Design questions about the supplier-caused flag**

*Why does this contract spell out its schema explicitly?*
Within Anthropic's claude-for-manufacturing plugin, the supplier-caused flag is "the only cross-area handoff". It moves a finding from `root-cause-capa`, a quality skill, to `supplier-quote-request`, a sourcing skill. The contract presents this as the plugin's cross-area proof point and says that a quality finding automatically starting a sourcing action essentially never happens today. Its explanation is that quality and purchasing occupy different systems and different departments.

*Chain 5 has three timestamps, so why does the flag carry two?*
The flag holds `escape_detected_at` and `determination_made_at`, the stamps that exist when it is emitted. The third, `rfq_issued_at`, marks the moment a request for quote goes out, and it belongs to `supplier-quote-request`. Its absence from the flag is intentional.

*Couldn't the consumer simply add that stamp to the flag?*
Doing so would mean writing back into a payload it had received, which reverses the direction of flow that the contract depends on. `supplier-quote-request` puts the stamp in its own sourcing record instead. According to the contract, this is "the only arrangement where each stamp is written by the skill that actually owns the event."

*Why not report a single escape-to-RFQ duration?*
A single blended figure would conceal which half of the process changed. The contract describes the split into an investigation segment and a handoff segment as "deliberate, not an accounting nicety". In its illustration, if the plugin shortens the handoff from two weeks to two days, that gain has to be visible while the investigation still takes a week.